On her first week at a logistics firm, Ines wants to know which add-ons ship with her terminal coding tool and whether her employer has fixed any of them in place. The dim suggestions in the empty input line also distract her.

Both answers are in the `/plugin` command of Claude Code, as of version 2.1.333. That release added a Built-in tab, which lists built-in plugins by group with plain names. The tab also shows the ones that an organization's settings lock on or off, so Ines can see what her firm has decided.

The same release added an "Example prompts" switch in `/plugin`. It turns off the "Try …" examples that appear in the empty prompt. Ines types `/plugin`, reads the Built-in tab, and uses the switch.